A travel agency subscribes to an itinerary builder powered by Claude and uses it two ways. Its agents draft trips in it, and the agency also embeds it on its website for vacationers to chat with. The vendor's developer planned to route all of the agency's requests down one no-retention path.

That plan covers too much. With zero data retention (ZDR) for end customers, an end customer that serves Claude to customers of its own can get ZDR only for its internal use. Assuming the agency is eligible, the agents' drafting can get ZDR, and the vacationers' chats can't.

For the models that its terms cover, the vendor separates requests into two groups, for example with a workspace for each. Eligible end customers' requests get ZDR. Requests from end customers who aren't eligible stay on standard data retention in the other group.